**Sixty interview transcripts in one directory**

A graduate student has sixty interview transcripts in a directory on his laptop. He has been uploading them to Claude one by one, then saving each summary back by hand.

Add folder solves both halves of the chore. It is an option in the + menu of the Claude desktop app, and it hands Claude a whole folder on the computer to read from and save into, instead of taking files one at a time.

He opens the desktop app, chooses Add folder from the + menu and gives Claude the transcripts folder. Then he can ask, "Summarize each interview and save the summaries in this folder." Two conditions apply: Add folder belongs to the desktop app, and it is available on paid plans.